Will Claude think before answering if Java code says nothing about thinking? Check the model first. The request below never calls `.thinking(...)`, yet Claude Opus 5.6 has thinking on for it, because that model, like Claude Opus 5.5 and Claude Sonnet 5.6, has it on permanently. Pointed at Claude Opus 5, the same code runs the default adaptive mode, where Claude sets the timing and amount of thinking itself. Claude Opus 4.7 and Opus 4.8 would answer it without thinking.

```java
MessageCreateParams params = MessageCreateParams.builder()
    .model("claude-opus-5-6")
    .maxTokens(16000L)
    .addUserMessage("What is 27 * 453?")
    .build();
```